**Q: To tame tail latency, we race two identical Claude API requests and keep whichever answers first. Compatible with message threads?**

That pattern, called a hedged request, clashes with a message thread. A thread lets each call after a conversation's first send only its new messages, and it conflicts with any technique that sends one call twice. Hedging does that on purpose. A client retry does it too, so look for retry logic in your client as well as in the racing code.

Before you combine either one with a thread, check it against the field rules and unsupported features of message threads. If you then time threaded conversations, count the retries and failed continues in the time to first token that you report.